# The zoom-video-sdk-ios Skill: Purpose and Layout

Anthropic's knowledge-work-plugins repository on GitHub contains a partner-built Zoom plugin, a Claude plugin for planning, building and debugging Zoom integrations. One of its skills, `zoom-video-sdk-ios`, is defined in `partner-built/zoom-plugin/skills/video-sdk/ios/SKILL.md` and covers the Zoom Video SDK for native iOS apps.

The skill is meant for building custom iOS video sessions. Its description names three characteristics of that work: full control over the user interface, token-based session authentication, and event-driven flows for media and participants.

The front matter, the block of settings at the top of the file, sets the skill's name, marks it as not user-invocable, and lists five trigger phrases:

```yaml
name: zoom-video-sdk-ios
user-invocable: false
triggers:
  - "video sdk ios"
  - "zoom video ios"
  - "ios custom video"
  - "xcframework video sdk"
  - "ios video session"
```

Four of the five phrases contain "ios"; the exception is "xcframework video sdk".

The body of the file is mostly a guide to other files. Under the heading "Start Here" it gives a numbered reading order of nine items. The order opens with `ios.md`, then moves to two concept files, one on the lifecycle workflow and one on architecture. An example of the session-join pattern comes fourth, and high-level scenarios come fifth. Three reference files follow: an iOS reference map, environment variables, and versioning and compatibility. The last item is a troubleshooting file on common issues.